Daniel's formulation results look odd, and he wants to know whether published studies saw the same pattern. His habit is to keep Benchling open in one window and a literature search in another, pasting notes between them.

With the Benchling integration in Claude, which connects Claude to Benchling R&D platform data, he can choose to pull in public literature sources as well. Internal Benchling knowledge and external knowledge are then combined in one place. Including literature is his choice, and he can name it in the request, as in: "Summarize the key findings from Benchling experiments and highlight how they align with external literature trends." Benchling results still follow the access permissions set in Benchling. His company must have Benchling AI (Deep Research) and remote MCP enabled in its tenant, along with V3 API access that includes the AI Agents endpoint.